Thirty-two is the default number of Git requests that one self-hosted Claude Managed Agents server will carry simultaneously. The figure applies per server, can be lowered as far as `1`, and is controlled by `git.max_concurrent_transfers` (`CMA_GIT__MAX_CONCURRENT_TRANSFERS`). The size of an individual push is bounded separately, at 2 GiB (`2147483648` bytes) unless changed, with `1048576` bytes as the smallest accepted value. That second bound is `git.max_push_bytes`, or `CMA_GIT__MAX_PUSH_BYTES` as an environment variable.